**Q: How can I tell from an API response how many times Claude searched or fetched a page? I want to log it.**

Read `usage.server_tool_use` in the Claude API response. It sits next to the token counts and has a separate counter for each tool. For the web search tool the field is `web_search_requests`:

```json
{
  "usage": {
    "input_tokens": 105,
    "output_tokens": 6039,
    "cache_read_input_tokens": 7123,
    "cache_creation_input_tokens": 7345,
    "server_tool_use": {
      "web_search_requests": 1
    }
  }
}
```

For the web fetch tool the field is `web_fetch_requests`:

```json
{
  "usage": {
    "input_tokens": 25039,
    "output_tokens": 931,
    "cache_read_input_tokens": 0,
    "cache_creation_input_tokens": 0,
    "server_tool_use": {
      "web_fetch_requests": 1
    }
  }
}
```

Log the counter together with the token fields, since searches carry their own fee in addition to tokens, while fetches cost tokens only.